Every pause in Jonas's web app shows the same dialog with "Allow" and "Deny" buttons. That looks wrong when Claude is simply asking which database a project should use, since the user needs a way to answer. Jonas wants two different screens but can't tell the pauses apart.

His app is built on the Claude Agent SDK, where both kinds of request arrive through the `canUseTool` callback (`can_use_tool` in Python). The tool name, which is the callback's first argument, distinguishes them. A name such as `"Bash"` or `"Write"` means that Claude made a tool call which the permission flow, the SDK's sequence of permission checks, hasn't already approved or denied. That case suits the approval dialog. The name `"AskUserQuestion"` means that Claude is asking the user a question, so Jonas can route it to a screen for answers. A third name, `"SandboxNetworkAccess"`, marks a sandboxed command that needs network access.